**Asked our backend team for Claude token logs and got a shrug, because the app discards `response.usage`. Dead end?**

Not at all. Carry on with an estimate from the code: read how requests are built (system prompt size, tool schemas, loop depth, caching, model and effort) and rank the levers from that. With neither logs nor a bill total, express the ranking as relative buckets and skip specific figures. Then put "log `response.usage` per request" on the list of changes. It counts as a free-win diff in its own right, meaning a change that does not lower output quality. Once those logs exist, cache hit rate and the input/output split become measured values.